A developer scripting company slides placed each bullet in its own box, and now the lines don't align. The fsi-strip-profile skill, in the investment-banking plugin of Anthropic's anthropics/financial-services repository, warns that separate textboxes per bullet cause alignment issues. For strip profiles (pitch-book company profiles) it requires bullets for all body text, never paragraphs, with one textbox per section. In PptxGenJS, the skill's slide-building tool, an array goes to `slide.addText` and each item becomes a bullet:

```javascript
slide.addText(
  [
    { text: 'Headquarters: Austin, Texas; Founded 2003', options: { bullet: { indent: 10 }, breakLine: true } },
    { text: 'Segments: Automotive (85%), Energy (10%), Services (5%)', options: { bullet: { indent: 10 } } }
  ],
  { x: 0.45, y: 0.95, w: 4.5, h: 2.6, fontSize: 11, fontFace: 'Arial', valign: 'top', paraSpaceAfter: 6 }
);
```

Here `bullet: { indent: 10 }` controls indentation, smaller being tighter, and `paraSpaceAfter: 6` sets space after each paragraph in points.